A reviewer looking at an agent-written change to another agent's instructions can learn from the pull request why it was made and what is different. In Warp's GitHub issue triage example, the PR description covered both points: the feedback signals behind the edit and the alteration itself. Ordinary code review could handle it because the entire update was a skill file, a plain file holding an agent's knowledge. This is how updates from Warp's improver agent, the observer that edits base skills from human feedback, get reviewed.